**My understanding is that the incident.io plugin can write our architecture documentation, not just answer questions about our systems. Correct?**

Yes. The incident.io plugin for Claude includes a skill called `architecture-author`, which writes and maintains architecture docs. These are the documents that say what each system is, where it runs and what it depends on. They also record the real names of things, such as cloud projects, clusters, namespaces and hostnames. Because the skill maintains docs as well as writing them, existing documents are in scope too. Architecture docs are among the content that incident.io investigations draw on, alongside runbooks and skills. Questions about the systems are handled by a different skill, `architecture`.